**Updating an older approve-or-block hook in Claude Code**

To approve a tool call from a Claude Code `PreToolUse` hook, return `permissionDecision: "allow"`; to block one, return `permissionDecision: "deny"`; to explain either choice, use `permissionDecisionReason`. All three belong in `hookSpecificOutput`. They take the place of the `"approve"` and `"block"` values and the explanation that this event accepted at the top level of the JSON, in the now deprecated `decision` and `reason` fields.

```json
{
  "hookSpecificOutput": {
    "hookEventName": "PreToolUse",
    "permissionDecision": "allow",
    "permissionDecisionReason": "My reason here"
  }
}
```